# Reading MCP server statuses in Claude Code

The Model Context Protocol (MCP) lets Claude Code use tools from outside servers. An HTTP server is hosted at a URL, and a stdio server is a program that runs as a local process. You can see each server's status with `/mcp` inside a session or with `claude mcp list` in your shell.

Two statuses describe the same broad failure. `Failed to connect` and `Connection error` both mean that the server didn't start or that its URL didn't respond. Either one can also appear when an HTTP server rejects the token configured in `headers.Authorization`. A missing token looks different: a server that wants a token you haven't configured shows `! Needs authentication`.

The two failure statuses differ in how much they tell you. `Failed to connect` carries detail. Both `claude mcp list` and `claude mcp get <name>` print the HTTP status or error code along with any error text that the server returned, and that text often names the cause, such as a missing header or a rejected token. Before v2.1.219, the status appeared bare, and finding the cause took manual checks.

`Connection error` has no detail attached on any version of Claude Code. For this status you test the server directly, by running `curl -I` on the URL of an HTTP server or by running the configured command of a stdio server in your terminal.

When the detail points to a credential or a URL, read the warnings in the `claude mcp list` output as well. Claude Code flags config values that have hidden leading or trailing whitespace, which is a common cause of authentication failures after a token has been pasted.